**Lab exercise: retail and travel side by side in Claude for commerce**

*Goal:* see how the Claude for commerce blueprint, an open-source reference implementation for shopping and merchant agents, changes between two industries.

*Materials:* the retail and travel examples. Like the telecom and entertainment examples, each one pairs a customer storefront with a merchant portal, and the data behind them is fictional.

**Part 1: the retail storefront.** This storefront offers search, comparison, plans, cart, checkout, and memory, all over the built-in components. Work through the shopping agent's abilities in order:

1. Describe a need and ask for a shortlist with a recommendation.
2. Ask for a comparison of the finalists.
3. Request a coordinated set of items for an event, fitted to a budget.
4. Have the agent fill the cart and hand off to checkout.
5. Tell it something to remember for a later session.
6. Ask about a delivery or a return, which the agent answers from the store's order and policy systems.

Note which replies arrive as UI components. The shopping agent renders products, comparisons, plans, order status, and the cart that way, inside the conversation.

**Part 2: the travel storefront.** Plan a trip, and look for the two features particular to this example: inventory that is bound to dates, and an itinerary component.

**Part 3: both merchant portals.** Find each feature below.

| Retail portal | Travel portal |
| --- | --- |
| Daily digest | Occupancy calendar |
| Staged restocks and listing fixes | Date-window rate moves |
| Analysis delegate over a SQL view | |

*Write-up:* list which of these features your own business would need, and say whether dates constrain your inventory as they do in the travel example.